**What was the point of skill archives in the MCP skills proposal, before they got cut?**

They offered two benefits. In an earlier revision of SEP-2640, the Model Context Protocol (MCP) Skills Extension created on 2026-04-23, a skill entry could advertise a gzip-compressed tar or ZIP archive of the whole skill directory.

The first benefit was fewer requests: a host could fetch a multi-file skill in a single `resources/read` instead of making one call per file. The second was metadata: an archive could carry UNIX file metadata, specifically executable bits and symlinks, which individually served resources cannot represent.

Neither benefit is available in the final extension, because the Core Maintainers removed archives during review. Skills are retrieved as individual resources.